# Troubleshooting: finding the outcome of a directory resync in the Compliance API

**Symptom.** You see that an organization directory resync began, but you cannot tell from the Compliance API activity feed whether it worked.

**Cause.** The `org_directory_resync_started` activity only says that the resync was started asynchronously. The result is a different activity: `org_directory_resync_completed` for a successful run, or `org_directory_resync_failed` for a failed one.

**Fix.** Request all three types together:

```
GET /v1/compliance/activities?activity_types[]=org_directory_resync_started&activity_types[]=org_directory_resync_completed&activity_types[]=org_directory_resync_failed
```

All three types carry `resync_uuid`, a string holding the UUID that identifies the resync run. Take the value from the started record and look for a completed or failed record with the same one. A page can contain fewer than `limit` activities while `has_more` is `true`, so continue paging until `has_more` is `false` before deciding that no outcome was recorded.

**Related problem: the failed record does not say what the run targeted.** The list of targets lives on the started record, in the optional `sync_destinations` array of strings. Example destinations are accounts and rbac. Follow `resync_uuid` back from the failure to the start and read the array there, allowing for it to be missing.

**Related problem: an activation record was mistaken for a resync.** `org_directory_sync_activated` has a similar name but records that directory sync was activated for the organization. Its fields do not include `resync_uuid`, so it cannot be matched to a run and says nothing about whether a resync succeeded.